# Choosing an effort level in Claude Code: a decision guide

Effort is the main control in Claude Code for how long Claude thinks before it answers, and you change it inside a session with `/effort`. On most plans and providers a session runs the default Opus model at `medium`. Work through the questions below before moving it.

**Is this everyday feature work with a clear scope?** Stay at `medium`, which is plenty for that kind of task.

**Does a correct result depend on cases that are quick to overlook?** Run `/effort high` or `/effort xhigh`. Typical examples are a bug in code someone else wrote, a flaky test, and a schema change where every reader of the old shape has to be found. At these levels Claude checks more edge cases and verifies more of its own work before replying, and you pay for that in time and tokens.

**Are you trading quick turns and reviewing every result yourself?** Run `/effort low`. Brainstorming, a first sketch and a rename across a few files all fit. A starting point arrives sooner, and because you steer each step, longer deliberation would mostly have added waiting.

**Is it a hard problem that Claude should work through without you?** That is what `max` is for, and hunting for a security vulnerability is a good example. Avoid it on ordinary tasks, where it tends to overthink: the answer costs more and may be no better than the one `high` would have produced.

**Does only the next message need deeper thought?** Leave the setting alone and put the word `ultrathink` in that prompt. This suits a single tricky question in the middle of otherwise routine work.